A 400 error from the Claude Messages API can come from code that stamps the same options onto every entry in `tools`. If `strict`, `defer_loading`, `allowed_callers` or `eager_input_streaming` lands on the entry that Claude uses to wait for async tool results, the request is rejected. Among the optional properties that tools share, `cache_control` is the only one allowed there. Exclude the wait tool, type `wait_20261101`, when you apply the others.